# Design note: model gateways and cloud providers in a self-hosted Claude Managed Agents upgrade

Deployments of self-hosted Claude Managed Agents that reach models through a gateway, proxy, or cloud provider need an inference review before moving to 0.20.0. Four issues arise on this path.

## Compaction requests
This item applies from 0.17.0 or earlier. Some model gateways, proxies, or inference providers refuse compaction requests, and long sessions then fail. In that setup, add every model ID under `compaction.summary_triggers`, paired with a token count equal to 60% of that model's context window.

## Fast mode
For upgrades from 0.16.0 or earlier, find agents that use fast mode in either of these combinations:

- with Claude Opus 4.8
- with any model on Amazon Bedrock, Microsoft Foundry, or a `bedrock-invoke` model gateway

Update those agents to meet the fast mode requirements. Left alone, they run at standard speed and report no error. You also can't save such an agent or override a session's model with fast mode.

## Output token ceiling
Also from 0.16.0 or earlier: when `claude-opus-4-6` or `claude-opus-4-7` runs through a model gateway or Amazon Bedrock, requests for 128,000 output tokens might be refused or throttled there. Only if that happens, set `max_tokens: 64000` for those models under `models.settings`.

## Endpoint URLs
Upgrades from 0.16.0 or earlier must also inspect the server's `ANTHROPIC_BASE_URL`, its AWS endpoint, and each credential profile's `base_url`. An `@` located after the host has to be encoded as `%40`, or the server doesn't start. The identity setting `issuer_url` has a different remedy for the same failure: obtain an address free of the `@` from the identity provider.